For months, a travel-booking assistant has run a small trick at startup: it sends its long instructions to Claude, asks for a one-token reply, and throws that token away, purely so the next real request starts faster.

That trick is the `max_tokens: 1` workaround for warming the prompt cache, which stores a prompt prefix for reuse. The Claude Messages API has a direct way to do it: set `max_tokens: 0`. The API reads the prompt, writes the cache at the `cache_control` breakpoint, and returns an empty `content` array.

Prefer `max_tokens: 0` wherever the request allows it. No output is produced, so no stray token needs discarding. No output tokens are billed, though a cache write is still charged if the prefix isn't already cached. The request's intent is also unambiguous. Some requests don't allow zero, including those with `stream: true` or `thinking.type: "enabled"`, and those inside Message Batches.